**`invalid_request_error` and the four validation points for web tools**

`invalid_request_error`, sent with status 400, is the response Claude Managed Agents (beta header `managed-agents-2026-04-01`) gives when the settings of the `web_search` or `web_fetch` tool violate a format rule or a limit. The API runs this validation in four places: agent creation, agent update, session creation and session update. The two session requests are validated when they supply `tools`. A domain written as an IP address is one format violation, and a domain list with more than 64 items is one limit violation.